A consultant has finished the Mac settings for debugging and launched Excel, yet she sees no entry for the Claude add-in in Safari. She wonders where to click and what name to look for.

According to the debug command of Anthropic's claude-for-msft-365-install plugin, the task pane, the panel in which the Claude Office add-in runs, must itself be open. A running Office app is not enough for it to appear under Safari's Develop menu.

Once the pane is open, two routes attach Safari Web Inspector:

- Right-click inside the task pane and choose **Inspect Element**.
- Go to Safari → Develop → *[your machine name]* and find the add-in host, which is `pivot.claude.ai` in production and your configured domain otherwise.

The three macOS gates come first: Office developer extras, Safari's Develop menu and, on Sonoma and later, the Developer Tools allowlist.